`connector_scope.scope` in the `anthropic_rbac_role_permissions` data source of the public-beta Anthropic Terraform provider names an OAuth scope that the role may receive when tokens are minted for the connector. It follows the same encoding rule as the `tool_name` field. A scope containing characters outside `[a-zA-Z0-9_-]`, or colliding with a reserved form, appears server-encoded in the stable form below. OAuth scopes routinely contain `:` and `/`, so most appear encoded.

```text
{prefix}_{32-hex}
```